**Can one session see another session's files?**

A file that one session writes to its container filesystem is not shared with another session in a cloud environment of Claude Managed Agents, a beta feature. Filesystem state is separate per session there. When reviewing what sessions have in common, check their attachments as well: if several sessions attach one and the same memory store, that memory store is shared among them.